The npm package `@anthropic-ai/sdk` contains the Anthropic TypeScript SDK, and its client class is brought into a file with `import Anthropic from "@anthropic-ai/sdk"`. The Claude API quickstart installs it into a `claude-quickstart` folder that has already been through `npm init -y` and `npm pkg set type=module`. The program file is executed with `npx tsx quickstart.ts`.

```bash
mkdir claude-quickstart && cd claude-quickstart
npm init -y
npm pkg set type=module
npm install @anthropic-ai/sdk
```

```typescript
import Anthropic from "@anthropic-ai/sdk";

const client = new Anthropic();
```